Halfway through long jobs, a data-migration agent on the Claude API suddenly pays to write its whole history again. The code adjusts settings as it goes and stamps changing text near the top of the prompt.

These are cache-breakers: changes that stop prompt caching from matching the earlier prefix. The developer should audit the loop for each of them:

- dynamic content above a cache breakpoint
- changing `thinking` or top-level `effort` between requests (treat either as starting the cache over)
- setting or changing a structured-output format
- switching `speed`
- changing a task budget mid-task
- every context-editing pass
- switching models mid-conversation, since caches are per-model

One more cause comes from the API side. When the API drops a thinking block, the messages cache changes from that block onward. In this agent, the changing text above the breakpoint and the shifting settings are the first suspects.